**`computer_toolset_20260801`: computer use out of beta**

`computer_toolset_20260801` is the toolset form of the computer use tool, which left beta on the Claude API on August 19, 2026. It needs no beta header. It supports batch actions, meaning several actions in one turn, has `zoom` enabled by default, and lets you configure each member of the toolset through `configs`. Earlier beta versions, such as `computer_20251124`, remain available. Upgrading an existing integration changes both the request shape and the tool handling.